Two annoyances slow down Hugo, a technical writer working in Claude Code. He pastes the same style rules into chat every morning, and he copies ticket details by hand from his team's tracker because Claude can't reach it.

Each problem has its own tool. For the repeated rules, he should write a skill: a `SKILL.md` file of instructions in Markdown that Claude reads, which changes what Claude knows and does. A skill is the choice when you keep pasting the same instructions into chat.

For the tracker, he needs an MCP server: an external process or service, written in any language, that gives Claude tools and so changes which tools Claude has. An MCP server is the choice when Claude needs to reach an external system. Neither a skill nor an MCP server can draw in the Claude Code interface; that takes a mod.